Before giving Claude the ability to retrieve URLs, ask two questions: is the environment trusted, and is the data non-sensitive? At least one answer should be yes. Where untrusted input is processed alongside sensitive data, data could be exfiltrated, and some of that risk persists despite the limits that Claude Platform places on fetchable URLs. This warning applies to the web fetch tool.